Fixing a bug, generating a targeted piece of code, analyzing data, creating content, understanding visual input, and running an agent that uses tools are all typical uses of one Claude Platform model. These jobs fall under well-scoped coding, agent, and enterprise workloads, which is the category Anthropic built Claude Sonnet 5.6 to handle. Its Claude API model ID is `claude-sonnet-5-6`.